**Q: I'm new to Claude for Manufacturing. Once the `onboarding` skill has finished asking about our plant, what happens to all those answers?**

A: They get assembled into the Plant context profile, the memory block that every skill in the plugin reads. Step 11 of `onboarding`, part of the Claude for Manufacturing plugin in the anthropics/claude-plugins-official repository, tells Claude to do three things in order: show you the full profile, write it once you approve, and render the config profile page, an HTML copy that serves as the plant's readable record. Claude is not meant to invent a layout for any of this. The format and the field names are fixed by the skill's `reference/config-profile.md` file.